Schema extension in the anthropics/healthcare fraud-detection skill is additive only. When a payer's data carries a field that detectors could use and `claims-schema.sql` lacks it, such as `place_of_service`, `taxonomy_code` or `drg`, Claude proposes a statement of this form:

```sql
ALTER TABLE … ADD COLUMN …
```

It appends the statement to `claims-schema.sql` with a comment and notes it in the payer's `mapping.md`. Existing columns are never renamed or dropped, because the detectors depend on their names.